**Our agent framework rebuilds the tool list on every step, picking whatever seems relevant. Any risk with Anthropic's server tools?**

There is one whenever a step resumes a turn in which a server tool call hasn't run yet. The Claude API needs that tool defined in order to execute it, so freeze the `tools` array until the turn is resolved. Two situations trigger the problem:

- A `pause_turn` response can end on a `server_tool_use` block that is still unrun. Omitting that tool from the continuation produces a validation error.
- A turn that mixes a server tool with a client tool stops at `tool_use` with the server call deferred. Omitting it when you return results produces a 400 whose message ends like ``but no `web_fetch` tool was provided``.